A podcast editor, Ibrahim, has a folder of chimes he recorded and is looking for the place to put them so his Claude Code mod plays one in the Desktop app's Code tab.

Theme sound doesn't use audio files. In the `sound` object that a mod passes to `$.theme.set`, each sound is described as layers of tones and noise, and the Desktop app makes the audio from that description. A chime becomes a layer of notes:

```javascript
const sound = {
  cues: {
    done: {
      layers: [{ wave: 'bell', notes: ['C5', 'E5', 'G5'], step: 0.15, gain: 0.3 }],
    },
  },
}
```

`bell` is one wave and `brown`, a noise, is another. To find the remaining waves, fields, and allowed ranges, Ibrahim reads `ThemeSound` in the types for his build. The feature needs Claude Code v2.1.329 or later in the Code tab.